**What does the Android skill for Virtual Agent in the Zoom Claude plugin actually cover?**

The skill is named `virtual-agent/android`, and it ships in the partner-built Zoom plugin in Anthropic's knowledge-work-plugins GitHub repository. Its subject is integrating Zoom Virtual Agent into an Android app through a WebView, the Android component that displays web content inside an app.

Its description lists four uses: Java/Kotlin bridge callbacks, native URL handling, `support_handoff` relay, and lifecycle-safe embedding. So it applies when your Java or Kotlin code has to receive callbacks from the embedded page, when links need to be routed natively, when `support_handoff` has to be relayed, or when the embed needs to be safe across the lifecycle.